Kwame knows that a disputed invoice and a suspected bug are beyond what he can settle from the support inbox, but he is unsure who should receive each one.

The `/customer-research` skill in Anthropic's customer-support plugin sets out an escalation path that matches question types to six destinations:

1. **Subject matter expert:** technical or domain-specific questions
2. **Product team:** roadmap, feature or capability questions
3. **Legal/compliance:** terms, privacy, security or regulatory questions
4. **Billing/finance:** pricing, invoice or payment-related questions
5. **Engineering:** custom configurations, bugs or technical root causes
6. **Leadership:** strategic decisions, exceptions or high-stakes situations

Following this path, Kwame's invoice dispute goes to billing/finance and the suspected bug goes to engineering. If the customer then asked for an exception, that request would go to leadership, and a question about a future feature would go to the product team.